# Diagnosing cache misses in a Batch API job with a large policy manual

**What was observed.** A product-listing classifier was moved to the Claude Batch API because no one waits on its results. Every prompt includes a long policy manual, and prompt caching is enabled. The job runs at midnight and at noon, and its usage logs show some cache misses.

**Check whether the misses come from concurrency.** Misses among concurrent batch requests are not cache breakers, and there is nothing in the prompt to repair on their account. If the cache otherwise reads well, it needs no change.

**Check the gap between calls.** The 1-hour TTL (time to live), or a keep-alive, is for gaps that run past five minutes. Switching to the 1-hour TTL will not carry the cache from the midnight run to the noon run, because it does not reach calls that are hours apart.

**Check whether the manual has to be in the prompt.** A large reference document sent on every call can move behind a tool or skill. Leave it where it is if each listing needs most of the manual rather than a section, or if the eval shows misses on cases that depend on rules the model must go and find.

**Check that batch still fits.** A tool loop can be flattened into one request for the Batch API by pre-fetching its inputs, which is one way to supply only the relevant manual section. Flattening should be skipped when it changes how the model reasons, and the Batch API itself should be skipped for any path where a user is waiting.